**`VideoPreviewHandler::onRawDataFrameReceived`**

`onRawDataFrameReceived` is the frame callback of `VideoPreviewHandler` in the Zoom plugin's Zoom Video SDK WinForms wrapper. It casts the stored gcroot reference back to the managed `ZoomSDKManager`, proceeds only if both handler and data are non-null, hands the Y, U and V buffers plus the stream width and height to `ConvertYUVToBitmap`, and fires the managed event through `OnPreviewVideoReceived`.

```cpp
void onRawDataFrameReceived(YUVRawDataI420* data) override {
    ZoomSDKManager^ handler = static_cast<ZoomSDKManager^>(m_managedHandler);
    if (handler && data) {
        // Convert YUV to Bitmap
        Bitmap^ bitmap = handler->ConvertYUVToBitmap(
            data->GetYBuffer(), data->GetUBuffer(), data->GetVBuffer(),
            data->GetStreamWidth(), data->GetStreamHeight(), ...);
        
        // Fire managed event
        handler->OnPreviewVideoReceived(bitmap);
    }
}
```